If you want to reduce how much of your project is exposed to an attacker, Claude Code can study the reachable parts and suggest changes that make them smaller. Launch it from the repository root, and use auto mode if it's available to you. The Claude Security plugin calls this job an attack surface analysis, and this command starts it:

```text
/claude-security:attack-surface-analysis
```